When a receptionist at a veterinary clinic chain pastes a full day's appointment export into Claude, the company's screening server blocks it and the receptionist sees a wall of debugging output that stops abruptly. The developer had assumed the rejection text went only to a log.

That server is an Inference hooks integration, available only to Claude Enterprise organizations: an HTTPS AI security server that receives each governed request from Anthropic and answers with an allow or deny verdict. On a denial, the `deny_reason` text it returns is displayed to the person whose request was blocked, truncated at 500 characters. The developer should move the debugging output into the server's own records and fill `deny_reason` with a sentence or two addressed to the receptionist, well under the limit: "Whole-day exports aren't accepted here. Paste only the appointments you're asking about, then resend."